The morning after an administrator tidied up the company's Claude Code policy, a mobile developer named Aiko found that a plugin she keeps in `~/.claude/skills/` no longer loaded. She had changed nothing herself.

Hers is a skills-directory plugin: a folder under `~/.claude/skills/` or a project's `.claude/skills/` that carries a `.claude-plugin/plugin.json`. The administrator had removed one entry from the `strictKnownMarketplaces` allowlist in managed settings because it matched no marketplace. That entry, `{ "source": "skills-dir" }`, is what keeps these plugins working, and without it they stop loading. The fix is to restore it:

```json
{
  "strictKnownMarketplaces": [
    { "source": "github", "repo": "anthropics/claude-plugins-official" },
    { "source": "skills-dir" }
  ]
}
```

If `strictPluginOnlyCustomization` locks any customization type, skills-directory plugins stop loading even with the entry present. Plain skills, meaning a `SKILL.md` without that manifest, aren't subject to the allowlist.